A missing viewer or an error tab for a Claude Managed Agents session is first handled by copying the terminal's URL into a browser on the same machine, inside its 2-minute window. Should that not work, or the window close, stop the CLI with Ctrl+C and get a new URL to paste by adding `--no-browser`. The last fallback is the terminal view, reached by omitting `--web`; a machine lacking a browser goes straight there. This sequence applies to `ant beta:sessions connect --web` in ant CLI 1.32.0 or later.